**Q: One of my developers did the new Entra ID `/login` in Claude Code this morning, but our OpenTelemetry collector still shows her Claude account email as `enduser.id`. Is something broken?**

Probably not. Claude Code sets `enduser.id` when it starts, so after a developer's first `/login`, the name appears from the next start.

With in-app Workforce Identity or Entra ID sign-in set up in the Enterprise Admin Console, Claude Code 2.1.345 and later fills the attribute like this, unless **End-user attribution** is off:

- If the in-app sign-in's token names the developer, `enduser.id` holds that name.
- If the token doesn't, it holds the email address of the developer's Claude account.

While developers use their own cloud credentials, `enduser.id` also holds the Claude account's email address. If the email remains after a restart, check those cases and her version.